Source of truth is a line in the `### ERP scope` section of the Claude for Manufacturing plant profile, and it is recorded per entity rather than once for the whole plant. Each kind of data can therefore come from a different system. In the plugin's sample, items and sales orders come from the NetSuite connector while work orders come from an MES export:

```markdown
- **Source of truth:** items, sales orders - NetSuite connector; work orders -
  MES export
```